# Code review: the result journal for a Claude multiagent fan-out

**Context.** Anthropic's Python orchestration-mode example for the Claude API runs many `claude-opus-5-6` subagents (nested agent loops, one per subtask) in parallel. Starting dozens of them over is costly, so results are kept in a journal, a local JSON file at `JOURNAL_PATH`.

```python
_journal_lock = threading.Lock()


def _load_journal() -> dict:
    try:
        with open(JOURNAL_PATH) as file:
            return json.load(file) or {}
    except (OSError, json.JSONDecodeError):
        return {}


def journaled(prompt: str, compute) -> str:
    key = hashlib.sha256(prompt.encode()).hexdigest()
    cached = _load_journal().get(key)
    if cached is not None:
        print(f"[journal] cache hit for {key[:12]}", file=sys.stderr)
        return cached
    result = compute()
    try:
        with _journal_lock:
            journal = _load_journal()
            journal[key] = result
            temp = f"{JOURNAL_PATH}.tmp"
            with open(temp, "w") as file:
                json.dump(journal, file)
            os.replace(temp, JOURNAL_PATH)
    except OSError as error:
        print(f"[journal] write failed: {error}", file=sys.stderr)
    return result
```

**Key choice.** The journal is content-addressed: the key is the SHA-256 of the prompt. A hit returns before `compute()` dispatches a subagent, which makes the fan-out idempotent. Rerunning after an interruption pays only for unfinished subtasks.

**Write path.** Many threads write here, hence the lock. Inside it, the function reads the file again, adds its entry, dumps to a `.tmp` file and moves that into place with `os.replace`, an atomic operation on both POSIX and Windows.

**Read failures.** A file that cannot be opened or parsed raises `OSError` or `json.JSONDecodeError`, and the loader treats it as an empty dict.

**Write failures.** An `OSError` during saving produces a log line on stderr and nothing more. The final `return result` still runs, so the computed answer reaches the caller.

**Known limit.** Deduplication works from one run to the next, not inside one fan-out wave. Removing the journal file clears all recorded results.